To shrink a long conversation on Claude Fable 5.1 without invalidating earlier `thinking` blocks, let the Claude Platform do the reduction. Truncating or summarizing history inside the application rewrites turns that were already sent, and the preserved-thinking check then drops the later reasoning or fails the request. Reductions made through the platform's server-side compaction and context editing are accepted by the check. The on-demand form of compaction is included, but it is a beta, named `compact-2026-09-04`.